The Anthropic Python SDK and the Anthropic TypeScript SDK are official Claude API clients. The Python SDK is published on PyPI as `anthropic`, with `2.25.0` as its latest version, and supplies a sync client, an async client, and Pydantic models. The TypeScript SDK is published on npm as `@anthropic-ai/sdk`, with `1.25.0` as its latest version, and supports Node.js, Deno, Bun, and browsers.